A QA tester named Arjun is building mock failures for a tool that assigns people to groups in a Claude Enterprise organization. He needs the exact failure names and statuses so that his tests match reality.

The tool calls the Claude API's Add RBAC Group Member endpoint, `POST /v1/organizations/rbac_groups/{rbac_group_id}/members`, which adds a User to an RBAC Group. Three specific error codes are listed for it:

- `rbac_group_grants_owner_access`, with HTTP status 400
- `rbac_group_owner_access_unconfirmed`, with HTTP status 400
- `sandbox_egress_restricted`, with HTTP status 403

Each code appears as the value of `error.details.error_code` in the response body, so that is where Arjun's mocks should place it. These three are not the only possible failures, because the endpoint can also return the general HTTP errors. The RBAC Groups API is available to Claude Enterprise organizations only.